A developer notices that Claude Tag sessions calling her team's ticketing service sometimes send their own placeholder `Authorization` header, and she wonders which value the service will actually see. A Claude Tag Bundle credential with `bearer` auth settles this. A Bundle credential is a secret that Claude Tag adds to a session's requests to an outside service, and the `bearer` type sends fixed headers. Each of those headers replaces a header of the same name that the session sent, so the stored `Authorization` header takes the placeholder's place.

The Claude API's beta Update Bundle Credential endpoint returns such a credential with an `auth` object like this one:

```json
{
  "headers": [{"name": "Authorization"}],
  "type": "bearer"
}
```

When she updates `bearer` auth, the object that she sends replaces the whole existing one.